**Q: Our carts get cleaned up after a day of inactivity. I wrote that in the README for our MCP server. Is that enough, or should it go somewhere else too?**

Put it in the description of the tool that creates the cart. SEP-2567 (created 2026-03-11) recommends documenting a state handle's durability in the `create_*` tool's description, for example "returns a basket_id; baskets expire after 24h idle". The model sees that text when it decides whether to create state, whereas a policy found only in server documentation, like your README, is not visible to it. The policy needs stating because handles outlive connections by design in the sessionless Model Context Protocol, so "the state lasts until the connection closes" no longer applies. This is non-normative guidance.